**What `view` does with its `path`**

`view` is the command that reads in Claude's text editor tool (`str_replace_based_edit_tool`, Claude Messages API). Its effect follows from what `path` points to. For a file, it examines the contents, either in full or limited to a range of lines. For a directory, it lists what the directory contains.

```json
{"command": "view", "path": "primes.py"}
```

```json
{"command": "view", "path": "src/"}
```

The first `input` asks for a file's text, and the second asks for a directory listing.